**Q: I'm a little nervous about an assistant touching my social accounts. Am I right that the canva-creator skill queues HubSpot posts as scheduled rather than marking them published?**

Yes, that is right. The canva-creator skill in Anthropic's small-business plugin has a HubSpot staging reference that tells Claude to create every social post with `status` set to `"SCHEDULED"`. The instruction appears twice: once where posts are created ("Stage as `SCHEDULED`, never `PUBLISHED`") and again in the field table, where `status` is always `"SCHEDULED"` and never `"PUBLISHED"`. In the request to `POST /marketing/v3/social/posts` the field looks like this:

```
"status": "SCHEDULED"
```

Keep in mind that scheduled posts do publish automatically at their send time unless you cancel them in HubSpot first.